**`BetaRefusalFallbackHandler`: blocks removed before the last handover**

`BetaRefusalFallbackHandler` is the C# form of Claude's client-side refusal fallback middleware (beta). Besides removing `fallback` blocks, which mark handovers between models, it cleans any history turn that contains one. From the content before that turn's last `fallback` block, it drops thinking blocks, `connector_text`, every `tool_use`, and each `server_tool_use` that has no result. Go's `betafallback.BetaRefusalFallbackMiddleware()` and Java's `BetaRefusalFallbackInterceptor` remove the same set.